Lena, a data analyst at a travel company, keeps customer reviews in tables and wants a language model to process each one. She has never connected a model vendor to her data and would like step-by-step help. The Pixeltable plugin in the Claude marketplace supplies a slash command for this:

```
/add-provider
```

The command walks her through wiring up any supported AI provider, such as OpenAI or Anthropic, as a computed column in her Pixeltable tables. A computed column is one whose values are produced automatically. This matters for Lena because, according to the plugin's listing, inserting a row automatically triggers the entire computed-column pipeline. Once the provider is set up as a computed column, a review inserted as a new row goes through that step.